**Q: I've been pasting whole manuals and big spreadsheets into the prompt because I thought Claude needed everything inline. Is there a leaner way?**

Inline is not the only route. For a long document, give the model a tool that returns just the page or the fields the task needs, and the rest of the document stays out of the context. For tabular data, code execution on the Claude API lets the model query a file in a sandbox.

Either approach reduces what the model has to read, which matters because uncached input tokens add to time to first token on each call that sends them. The model may now spend turns fetching material it previously had in front of it, so time the new design and check its answers on your eval before adopting it.